The path reads `/threads/{tid}/stream`, both IDs are correct, and the Claude Managed Agents server still answers 404. With a wrong path and a wrong ID ruled out, look at the request headers. Thread endpoints are in beta and exist only for requests that identify themselves as using it, so a request without that marker is treated as asking for something that isn't there. The piece to add is the managed-agents beta header.